**Q: I deleted a Code Artifact through the Claude Compliance API and got a 200. That means the content is already gone, yes? And can I get it back if I picked the wrong one?**

No on both counts. The call is "Delete Code Artifact":

```http
DELETE /v1/compliance/apps/code/artifacts/{artifact_id}
```

A 200 response means that the deletion is initiated and the Artifact is claimed. Removal of the content completes asynchronously, so the 200 does not confirm that removal has finished. As for recovery, the deletion is permanent. It removes the Code Artifact together with all its versions, and it is a destructive operation that cannot be undone.